**Zoom Phone audio items: scopes for get, list, update, delete?**

The Zoom plugin's granular scopes reference (in `anthropics/knowledge-work-plugins`) gives these OAuth scopes for the Zoom Phone Audio Library API:

| Endpoint | Granular scope |
|---|---|
| Get an audio item | `phone:read:audio` |
| List audio items | `phone:read:list_audios` |
| Update an audio item | `phone:update:audio` |
| Delete an audio item | `phone:delete:audio` |

All four also come with an `:admin` or `:master` suffix, so deletion appears as `phone:delete:audio`, `phone:delete:audio:admin` and `phone:delete:audio:master`. Listing is the odd one out, since its resource name is `list_audios` rather than `audio`.